**Q: Our MCP client talks to lots of servers we've never seen before. How can it tell whether one accepts a URL as the client ID, and what happens if it doesn't?**

Look at the server's OAuth metadata. Under SEP-991, a Model Context Protocol (MCP) proposal created 2025-07-07, servers advertise support for Client ID Metadata Documents (JSON client descriptions hosted at the HTTPS URL used as `client_id`) like this:

```
client_id_metadata_document_supported: true
```

Your client detects that flag. Where support is unavailable, it can fall back to Dynamic Client Registration (DCR), which sends client metadata to the authorization server's register endpoint, or to pre-registration, where a developer or user registers the client manually. SEP-991 is Final and reflects the design as accepted; the current MCP specification is authoritative.